**Python folks: what does the constructor look like with scripting and uploads both enabled?**

For the beta browser toolset in Claude's Python SDK, turn the two members on through `configs` and supply an approval callable:

```python
browser = MyBrowser(
    backend,
    configs={"javascript_exec": {"enabled": True}, "file_upload": {"enabled": True}},
    confirm=make_confirm(),
    url_policy=url_policy,
)
```

`MyBrowser` is your driver class, and it has to implement both members. `make_confirm()` is your function that returns the `confirm` callable, and `url_policy` is your check on `navigate` URLs.

This call isn't complete for uploads. `file_upload` also needs a `file_policy`, such as a `BetaLocalFilePolicy` with one upload directory, which protects only a browser that shares the SDK process's filesystem. Enable `javascript_exec` only after egress rules, the network limits on outbound connections, hold the browser to the hosts your task needs.